**Claude Tag's Configure page and the "Respond automatically" toggle**

The Configure page of a Slack channel is the fallback when Claude Tag doesn't confirm a request to respond only when @-mentioned. To use it:

1. Open the **Configure** link in the footer of any Claude reply in the channel.
2. Turn off the **Respond automatically** toggle.
3. Click **Save**.

If the page says an admin has locked the channel's settings, ask an admin to turn automatic replies off for the channel.